**Q: Someone told me Anthropic plans Claude Code more through prototypes than design documents. True?**

Yes, by Anthropic's own account. In its December 17, 2026 article "The path to an AI-native SDLC", Anthropic said that for Claude Code it now planned more in PRs (pull requests) and prototypes and less in design docs. Many internal users tried the prototypes, and the team acted on their feedback. The article presents this as the Run level, the most mature of its three levels (Crawl, Walk, Run), for the Design stage of the software development lifecycle. It adds one condition about sign-off: if Claude rates a launch low risk, the team can approve its own project security review.